**The `claude-code-guide` agent in Claude Code**

`claude-code-guide` is a built-in Claude Code helper agent that Claude uses when you ask questions about Claude Code features. It runs on Haiku. The agent can switch models if the default Haiku isn't available in your cloud provider account or LLM gateway and you haven't pinned one. In that case it can use the value of the `CLAUDE_CODE_SUBAGENT_MODEL` variable, or else your conversation's model.